Workspace creation never finishes in the Claude Console for the developer of an auction house's internal lot-description assistant. His organization has a Legacy Zero Data Retention (ZDR) arrangement, and he still plans to bring the company's own encryption key.

For Enterprise Frontier Safeguards (EFS), in beta on Claude Platform on AWS, a creation that doesn't finish is a case for the Anthropic account team. The same goes if the **Enterprise Frontier Safeguards** card or the bucket can't be selected during creation. Once the workspace exists, he creates and registers the key, then attaches it on the workspace's Data retention page (https://platform.claude.com/data-controls/retention). The key is optional, and attaching it is permanent. Checking the setup is the last step.